**We have no usage history on Claude Enterprise, so any spend cap I pick is a guess. What's the sensible way to start?**

Start tight. When usage is genuinely unknown, because you have no history or are opening new surfaces, set low caps and treat each request for more as evidence of what people really need. Those requests give you the data to rightsize the budget.

Then act on the evidence in one move. Once the first month backs it up, re-base the group's cap, the per-member limit everyone in that group inherits, to the usage you observed. Avoid approving small increments over and over, which is not what raising on evidence means.